After writing his own server configuration, an engineer at an electronics reseller finds that operators approve changes but none of them take effect. He is running the Managed Agents merchant agent from the anthropics/commerce-agents repository, and the setting to check is `require_host_approval`.

On the Managed Agents path, the approval surface is the platform's pause on `apply_change`, the tool that applies a staged change and waits for confirmation. For that reason the MCP server's `default_config` sets:

```python
require_host_approval=False
```

A config passed to `build_server` has to set the same value, or every apply is held. Setting it does not switch off the other protections: the provenance and guardrail checks run on every stage and every apply either way.